`status` on a `tool_result` block in the Claude API's beta Messages endpoint gives the state of the tool call after that result. The values `completed` and `failed` both end the call, and `failed` has the same meaning as `is_error: true`. A block cannot send `status` and `is_error` together. When `status` is absent, the call ends as `failed` if `is_error` is true and as `completed` otherwise.

```json
{"type": "tool_result", "tool_use_id": "call_04", "status": "completed", "content": "Done"}
```